A 400 error that names blocked hosts at session creation in Claude Managed Agents occurs when the agent declares MCP servers that the environment's `limited` network policy does not permit. Two fixes exist. One is to list every MCP server domain in `allowed_hosts`. The other is to enable `allow_mcp_servers` in the environment's JSON `networking` block:

```json
{
  "networking": {
    "type": "limited",
    "allow_mcp_servers": true
  }
}
```